**Q: I came across something called Akil in the Claude plugin marketplace. What does it actually do?**

Akil — New York City is a marketplace listing that brings New York City public records into Claude. Once it is added, you can explore five broad areas: properties and permits, public schools, city contracts and spending, organizations, and neighborhood context. The listing describes it as a way to explore NYC public records "with source references, context, and coverage limits," so where a record came from and how far the data reaches are part of what it offers. Someone researching a building's permits or looking into city spending could use it from within Claude.